Testing a Claude model upgrade on the Claude Platform is a five-step check that runs before a workload switches to a newer model version. First, find out whether the new model has data retention requirements. Second, work through its migration guide. Third, audit your prompts against the new model. Fourth, sweep the effort parameter, which governs how much thinking, tool calling, and self-verification the model does. Fifth, compare the new model's score and cost per completed task with the figures for the model you run now.